Gustavo's project already has build, test and lint targets in its Makefile, but he doesn't know how to word instructions so that Claude uses all of them before calling a job finished. His first draft was a vague "please check your work."

Claude Academy's AI-native SDLC playbook gives an example verification block for CLAUDE.md, the file that holds instructions for Claude:

```markdown
## Verifying your work

- Build: make build (must finish with "Build succeeded")
- Test: make test (all green; never skip or delete a failing test)
- Lint: make lint (zero warnings)

Run all three before reporting any task complete, and paste the output.
If a test fails, fix the code, not the test.
```

Every line pairs a command with its passing condition. The last two lines require all three runs with pasted output, and direct Claude to repair the code when a test fails.